A policy analyst in Tokyo prepares a weekly memo on Taiwan and has been burned before by AI summaries that she could not check against any article. She wants answers whose origin she can look up.

The connector 中央社新聞 CNA TAIWAN NEWS addresses this. It is listed in the Claude marketplace at claude.com/marketplace/plugins/cna-mcp under the tagline "Taiwan CNA news, sourced answers." The connector lets Claude directly query the proprietary database of CNA (中央社), so that answers can be traced back to the original news articles.

One condition applies before she can start: the connector requires an active account, which the Chinese text of the listing describes as registering for a subscription plan. The listing page has an "Add to Claude" button for adding it.